Text placed in a Claude API request is available for the model to refer to while it answers, and so is the answer as it is generated. This body of text is distinct from training data and serves as the model's "working memory". On Claude Platform it is called the context window.